If Claude Code has stopped auto-updating, or `/fast` says fast mode is unavailable on the Anthropic API, check whether background traffic was switched off. Stopping the telemetry, version checks, and similar requests that bypass an LLM gateway proxy also ends auto-updates and suppresses the check for fast mode availability. Updates then need another route, for example a package manager or managed distribution. The switch sits with the gateway variables, in shell exports or a settings file's `env` block, and is `CLAUDE_CODE_DISABLE_NONESSENTIAL_TRAFFIC`. In PowerShell:

```powershell
$env:CLAUDE_CODE_DISABLE_NONESSENTIAL_TRAFFIC = "1"
```